`DELETE /v1/organizations/spend_limits/{spend_limit_id}` removes a per-user override, the spend limit set for a single Claude Enterprise member through the Spend Limits API. It is one of two ways to roll back a cap that was raised temporarily for an incident. Use it when the member had no override before the raise. If they did have one, restore the cap that was recorded before the raise instead of deleting.

```
DELETE /v1/organizations/spend_limits/{spend_limit_id}
```